On an Enterprise plan, `/model` in Claude Code stores a saved default in a second place. Besides writing the `model` field in your user settings, Claude Code records the choice on your claude.ai account when you're logged in with that account. This requires Claude Code v2.1.280 or later. If you choose Default or `opusplan` (the mode that uses `opus` during plan mode and `sonnet` for execution), the recorded choice doesn't change.